**Get help, Contact Anthropic and the Claude directory email addresses**

**Get help** and **Contact Anthropic** are the options for reaching Anthropic about a plugin bundle submitted to the Claude directory; open the plugin in the developer portal, open its menu, and select one. The address `directory@anthropic.com` also takes plugin bundle questions, though replies there can be delayed. The address `mcp-review@anthropic.com` is the channel for MCP connector submissions.